The build-connector skill, part of Anthropic's Small Business plugin in the GitHub repository anthropics/knowledge-work-plugins, ranks four build paths for connecting a business tool to Claude. In order of preference, they are (1) an existing Claude connector or MCP server, (2) a Zapier connection, (3) a scheduled export, and (4) a screen-level workaround. Its instruction on choosing among them is to "prefer the boring one," on the grounds that the business owner cannot debug a clever integration that fails in November.